**My code treats `model` on a retrieved Managed Agent as a string like "claude-opus-5-5". A teammate says that's wrong. Who's right?**

Your teammate is. In the documented sample response of Get Agent, the beta Claude API endpoint `GET /v1/agents/{agent_id}`, `model` is an object and the model name sits inside it under `id`:

```json
{
  "model": {
    "id": "claude-opus-5-5",
    "effort": {
      "type": "low"
    },
    "inference_geo": "inference_geo",
    "speed": "standard"
  }
}
```

Read `model.id` to get `"claude-opus-5-5"`. The other three keys shown are `effort`, `inference_geo` and `speed`. Watch out for `effort` too, because it is itself an object, so the value `"low"` is found at `model.effort.type`. The `speed` value is the plain string `"standard"`.